**An agent's command can reach the dispatcher's port**

Testing her cluster's isolation, Farah has an agent run a command inside a self-hosted Claude Managed Agents sandbox and finds that it connects to the port of the `cma-dispatcher`, the pod that hands out work secrets. She suspects a mistake in her network rules.

This is expected. A Kubernetes NetworkPolicy selects whole pods, not single containers. The pod's `fetch` container has to reach the dispatcher, so a command the agent runs in the `worker` container can connect to that port too. The protection is at the request level: the dispatcher gives a work secret only to a request that carries the service-account token (upstream Agent Sandbox controller) or the nonce, a random per-sandbox value (GKE add-on). The `worker` container holds neither, so its connection alone obtains no work secret.